**I thought spiffe-helper was mandatory for Idira SWA with Claude. Can my application get the token itself?**

It can, by using a token provider. That is a function you pass to the Anthropic SDK, and it fetches the JWT-SVID (the short-lived SPIFFE identity token) from the Secure Workload Access (SWA) Agent. The token stays in memory, and the provider takes the place of running spiffe-helper and pointing the SDK at a file.

Two cautions apply. A token provider needs a third-party SPIFFE library and isn't available in every language. Your Claude federation rule must also match your workload's own SPIFFE ID, which can differ from spiffe-helper's, so recheck the rule if you switch approaches.